**`xhigh` and `max`: the top of the effort scale**

`xhigh`, short for extra high, is the effort level recommended on Claude Sonnet 5 for the hardest coding and agentic use cases. `max` delivers absolute maximum capability and places no constraints on token spending. Both are values of the effort parameter, the setting that trades Claude's intelligence against token spend, and both go beyond the Claude Sonnet 5 default of `high`.